Four of the five platforms that support Enterprise Frontier Safeguards (EFS) for customer traffic give a list of model names, against which a company checks the exact version it serves. EFS is the feature that keeps customers' safety data in a bucket held by the company or by the customer. The fifth platform gives no names, and its beta entry for the Messages API reads "All models". That platform is Claude Platform on AWS, which is separate from Amazon Bedrock (bedrock-runtime), where only Claude Fable 5.2, 5.1 and 5 are covered.